A software consultancy wants a status board listing each security control, what an admin last said about it, when that statement ends, and what it said before. The data arrives as `org_security_control_attestation_updated` activities, which are Security posture activities in Anthropic's Compliance API. An attestation is a person's statement about a control.

In the Open Cybersecurity Schema Framework (OCSF) 1.6.0 mapping, the `entity` object describes the attestation. Set `entity.type_id` to `99` (Other) and `entity.type` to `Security control attestation`. Then copy four fields unchanged: `control` to `entity.uid`, `status` (the attestation's value) to `entity.data.status`, `review_date` (its end date) to `entity.data.review_date`, and `previous_status` (the value before the change) to `unmapped.previous_status`.

```json
{
  "entity": {
    "type_id": 99,
    "type": "Security control attestation",
    "uid": "mdm_chat_required_organization",
    "data": { "status": "completed" }
  }
}
```

The earlier value lives outside `entity`, under `unmapped`.